Marisol builds a scheduling tool and wants her calendar page to appear inside Claude. She added her remote MCP server to Claude by URL, followed every test step, and got an empty frame with no prompt at all.

Her calendar is an embedded site: a website that an MCP App loads in an `<iframe>` inside its view, one rendered instance of the app's UI. For custom connectors, which users add by URL, embedded sites reach only a limited set of organizations, and not every conversation. Her organization may lack access if all three hold: the connector counts as custom, Claude didn't ask about the origins in the approval request or beside the view, and the view opens without the site.

To check, she opens the browser console on the Claude page and reads the line that begins with `[mcp-ext-apps-host]` and names `frameDomains`.